An engineer at a legal-drafting startup first tries customer enrollment by hand from her laptop, then wants a background job to do it whenever a law firm signs up. She needs to know how each of the two setups should authenticate.

For a platform offering Enterprise Frontier Safeguards (EFS) to its customers, onboarding calls (the user profile and eligibility list calls) accept one of two credentials, chosen by where the call runs:

* On her own machine, she uses CLI sign-in.
* For the background job, which is a workload, she uses a Workload Identity Federation token with the `workspace:developer` scope.

Either credential can be for any workspace in the organization that carries her customers' traffic. When she configures the job's federation token, the scope to confirm is `workspace:developer`.